A script and a person reach a self-hosted Claude Managed Agents server differently. A colleague who wants to create an agent and run a session without writing code visits the server's address, authenticates through your identity provider, and works in a webpage, which is the console on your server. A script, or any other code of your own, connects as an application by using the SDK or the `ant` CLI.